**Spot the errors: a draft AWS KMS policy statement for Anthropic CMEK**

The draft below is meant to limit an AWS KMS key, used as a customer-managed encryption key (CMEK) on Claude Platform, to chosen workspaces. Each workspace is identified by its compartment ID. The draft departs from the correct statement in four places. Find them before reading on.

```json
{
  "Sid": "LimitWorkspaces",
  "Effect": "Allow",
  "Principal": {
    "AWS": "arn:aws:iam::915198916910:role/anthropic-cmek-client"
  },
  "Action": ["kms:Decrypt"],
  "Resource": "*",
  "Condition": {
    "StringEquals": {
      "kms:EncryptionContext:anthropic:org_uuid": ["<ORGANIZATION_UUID>"],
      "kms:EncryptionContext:anthropic:compartment_uuid": ["<COMPARTMENT_UUID>"]
    }
  }
}
```

1. **The `Sid`.** The statement is called `AllowAnthropicCMEKCrypto`, and it replaces the statement of that name already in the key policy.
2. **The role.** The account number `915198916910` is right, but the IAM role is `anthropic-cmek-client-us`.
3. **The actions.** The statement allows both `kms:Encrypt` and `kms:Decrypt`. `"Effect": "Allow"` and `"Resource": "*"` were correct.
4. **The operators.** Only the organization ID sits under `StringEquals`. The compartment IDs go under `StringEqualsIfExists`.

The corrected statement reads:

```json
{
  "Sid": "AllowAnthropicCMEKCrypto",
  "Effect": "Allow",
  "Principal": {
    "AWS": "arn:aws:iam::915198916910:role/anthropic-cmek-client-us"
  },
  "Action": ["kms:Encrypt", "kms:Decrypt"],
  "Resource": "*",
  "Condition": {
    "StringEquals": {
      "kms:EncryptionContext:anthropic:org_uuid": ["<ORGANIZATION_UUID>"]
    },
    "StringEqualsIfExists": {
      "kms:EncryptionContext:anthropic:compartment_uuid": ["<COMPARTMENT_UUID>"]
    }
  }
}
```

One check lies outside this JSON: if the key already protects data, the policy needs one more statement in addition to this one.